JWKS source is the federation issuer setting that tells Anthropic how to obtain the public keys for verifying JWT signatures in Workload Identity Federation for the Claude API. Pick the value that fits how your provider publishes keys:

- `discovery`, the default, for a provider serving `/.well-known/openid-configuration` at its issuer URL.
- `explicit_url` to point directly at a JWKS endpoint.
- `inline` to upload the key set when the issuer is unreachable from the public internet, as with a private Kubernetes cluster.